Claude Managed Agents for Amazon Bedrock is a service that lets Amazon Bedrock customers build autonomous agents with Claude while AWS manages the infrastructure and the data processing. Anthropic announced that it became available in public preview. Claude Managed Agents itself is a suite of composable APIs for building and deploying agents at scale, and the Bedrock release gives AWS customers another way to build with it, alongside Claude Platform on AWS.